While porting security alerts for a ferry-ticketing app, a developer searches the records pulled from Claude Platform for two names he saw in example queries. Neither appears, and he suspects his import is losing data.

His import is fine. Anthropic's sample detection rules for Security posture use three kinds of names. Most, such as `type` and `actor.user_id`, are field names from the Compliance API Activity Feed. `stored_at` is the samples' name for the moment you stored an activity in your security information and event management (SIEM) system. Anything else is your own list or alias.

```sql
type == "org_security_control_attestation_updated"
AND actor.type != "system_actor"
AND NOT (actor.type == "user_actor" AND actor.user_id IN allowed_user_ids)
```

Here `allowed_user_ids` is a list that he keeps in the SIEM. He creates that list and maps `stored_at` to the storage time his pipeline records.